**Porting a tool-using agent to Google's Agent Platform**

An inventory of tools is a sensible first step when an agent moves to Claude on Google Cloud's Agent Platform. If the agent relies on web search, browser use, computer use, Bash, text editing or memory, each need maps to a tool of that name that is supported: the web search, browser use, computer use, Bash, text editor and memory tools. All six come under tool use, a supported feature of Claude Models on Google Cloud (Google managed).